**Truncated answers, but I'd rather not raise the output cap**

*With adaptive thinking on the Claude API, some replies end in `stop_reason: "max_tokens"`. We keep that limit tight for cost reasons. Is increasing it my only option?*

You have a second one. That stop reason means the request reached `max_tokens`, which covers thinking and response text together. One fix is to raise `max_tokens` so both fit. The other is to lower `output_config.effort`, the setting that controls thinking depth under adaptive thinking (`thinking: {type: "adaptive"}`). With less effort Claude reasons less, which leaves more of the cap for the answer. Given your cost limit, try the lower level first, and compare it on your own evaluations. Effort doesn't guarantee a token count, so keep watching for that stop reason.